Tomás, a freelance data consultant, dislikes surprises in his working sessions. He is about to set up a question-answering tool for a client's numbers and wants to know whether extra processes might start alongside his work without his knowledge.

Atlan's listing for its Analytics Agent plugin in the Claude marketplace addresses this directly. Written in the plugin's voice, it says: "When you start a build or an accuracy check, I can run helper agents in your session, and I say so first." Two triggers are named. One is a build, and the other is an accuracy check, which tests the agent on questions with known answers. In either case the plugin can run helper agents in the user's session, and by Atlan's account it announces this beforehand. Tomás should therefore expect a notice ahead of any helper agents at those two moments.